A mobile developer's setup script clones the app repository over SSH and then queries GitHub's GraphQL API for open issues. It ran fine until the company put a proxy between its self-hosted Claude Code sessions and outside services, and now both steps fail.

Both failures are known limits of the self-hosted Agent Proxy, which is in public beta. Git over SSH doesn't work through the proxy, and neither does GitHub's GraphQL API. The script has to stop relying on them for these sessions.

Other git and GitHub access can work, but it needs setup. An HTTPS clone is refused when no Claude Tag bundle or directly added connector or domain allows the host, unless the clone uses Anthropic-managed git. A GitHub token saved for the proxy should be a fine-grained or GitHub App token without administration permissions.